SEP-1303, titled "Input Validation Errors as Tool Execution Errors", is a Standards Track proposal for the Model Context Protocol (MCP). @fredericbarthelet is its author, and it was created on 2025-08-05. Its status is Final, and the document is preserved as a historical record of the design as accepted. Changes made to MCP after finalization do not appear in it, so the authoritative requirements are found in the current MCP specification and its changelog.